**Postmortem (illustrative): an effort sweep on the Claude Messages API that had to be rerun**

*What was attempted.* A developer wanted the cheapest effort level at which one Claude model passed an eval. To save setup time, the script changed the top-level effort partway through each conversation, and it tested only the lowest and highest settings.

*Fault 1: contaminated costs.* On the Messages API, top-level effort shapes the rendered prompt, so a mid-conversation change can invalidate all or part of the prompt cache. The resulting charges landed in the effort comparison as though effort had caused them. The rerun holds effort fixed inside every session whose cost is measured. It also stops assuming that different effort levels, or different models, share a cache, since the cache is per-model as well. A per-message form of effort keeps the cache on the models and `thinking` settings that accept it, but the script had used the top-level form.

*Fault 2: endpoints only.* Two extreme points cannot show the shape between them. Effort curves vary by model family and need not rise steadily: measured cases include a family where medium beat high, and a curve with a knee that endpoint sampling misses. The rerun does not infer the middle settings from the ends.

*Fault 3: no check that effort did anything.* The script never logged realized thinking tokens. That figure shows whether the effort dial is alive for a model family. In the rerun, a step to higher effort earns credit only if thinking tokens change. If they hold still, the remaining higher settings are the same configuration at a higher price, and the sweep of that model ends there.